**`token_jti`**

`token_jti` is an optional field on the Compliance API activity `ccr_agent_proxy_anthropic_oidc_token_minted`, recorded when the Claude Code agent proxy mints a short-lived identity token. It holds the issued token's unique identifier, its `jti` claim, for matching the event to the token a gateway or cloud provider received. It is not the same value as `mint_jti`, which identifies the mint attempt. `token_jti` is set only when `issuance_path` is `proxy_record` or `direct`, only for live sessions, and only when the identifier could be read.